A translation agency has finished a documentation project and no longer wants Claude looking at `acme/docs` from Slack. It is the only entry in the read-only list of the team's Claude Tag Bundle, the grant that gives Claude GitHub access wherever it is attached in Slack.

First, check for access that a removal leaves, such as access through another Bundle. Then use the Claude Tag API (beta, Claude Enterprise organizations only) to send the list without the entry. Here that means an empty list, which removes every entry. In the Python SDK:

```python
import anthropic

client = anthropic.Anthropic()

result = client.beta.organization.claude_tag.bundles.repositories.update(
    "capp_011CZkZjLP1cWxj5EtMmdgbq",
    read_only_repositories=[],
)
```

Had an `owner/*` wildcard covered the repository, the agency would replace the wildcard with the repositories to keep. That counts as adding them, which organizations with restricted changes can't do, and it ends coverage of repositories that Claude's GitHub App reaches later.